If a developer asks for a harness to be checked against Claude Fable 5.2 and names specific files or directories, those names define what gets examined. Other details may be answered by the repository. Where both are silent, the harness owner is asked. This is how a Claude API preserved-thinking migration, which repairs edits that invalidate earlier `thinking` blocks, establishes its three starting items: scope, quality bar and baseline.